**A storage cleanup that breaks saved chats**

To keep its database tidy, a wedding-planning assistant discards blank content before saving each conversation. It also reaches a vendor directory through an MCP server that another team maintains. On Claude Sonnet 5.6, resumed chats sometimes fail with a "bound to a different conversation" 400 error, although no visible message was altered.

The Messages API checks that the system prompt, tools, and messages before a returned thinking block haven't changed, and Claude Sonnet 5.6 returns this error by default when the check fails. Two things in this app can fail it without a direct edit. Leaving an empty thinking block out of the history is one, so the cleanup step should keep those blocks. A change in an MCP server's tool list is the other, so the developer should also check whether the vendor directory added or removed tools mid-conversation.